If the Claude Console won't send your Sign in with Claude OAuth app (beta) for review, look at which workspace you're in. Reviews go out only from the organization's default workspace. A second prerequisite applies to apps whose back end authenticates them, known as confidential clients: they need a client secret or a signed JWT configured on the **Client authentication** tab before the app is published.